**Ctrl+H as a custom shortcut in Claude Code**

*I'm new to terminal tools. I tried to make Ctrl+H a shortcut in Claude Code and it didn't take. What am I missing?*

Nothing is wrong with your syntax. Ctrl+H is one of the shortcuts Claude Code reserves, so no entry in `~/.claude/keybindings.json` can rebind it. The reason is what the key combination transmits: pressing Ctrl+H sends the ASCII backspace byte.

Windows adds a wrinkle. There, the way Claude Code interprets Ctrl+H is determined by two things, the terminal you run it in and the `CLAUDE_CODE_BS_AS_CTRL_BACKSPACE` environment variable. For the shortcut you had in mind, pick a different key combination that is not reserved.